**Direction and position, or just an element?**

Sliding a wide table to the right calls for a point in the viewport plus a direction, chosen from `"up"`, `"down"`, `"left"` and `"right"`. Reaching an element whose reference is already known calls only for that reference. Claude's browser use tool, `browser_toolset_20260801`, splits the two cases between members: the first is `scroll`, with its `CoordinateTarget` and `scroll_direction`, and the second is `scroll_to`, whose lone required input is a `RefTarget`.